**GIF dimensions in slack-gif-creator**

The slack-gif-creator skill, Anthropic's toolkit in the anthropics/skills repository for making animated GIFs for Slack, lists two sizes under its Slack requirements. Emoji GIFs are given as 128x128, a figure that the skill marks as recommended. Message GIFs are given as 480x480. Both formats are square, and which one applies depends on whether the animation is meant as an emoji or as a message GIF.